**Worked example: exploring, then editing, with Claude Code**

Priya has to restructure a repository that she hasn't read yet. She runs Claude Code v2.1.314 on her computer over a direct connection to the Anthropic API with server-side review. Two settings are on: `permissions.blockReadsOutsideWorkingDirectories` (v2.1.257 or later) and `permissions.blockWritesOutsideWorkingDirectories` (v2.1.314 or later).

**Stage 1: explore.** She starts in the permission mode that is best for looking through a codebase before changing it:

```bash
claude --permission-mode plan
```

In `plan`, reads need no prompt, and neither do commands that the auto mode classifier, a model that reviews actions, checks and approves.

Her read block normally prompts for file-reading commands that reach outside the working directories and for commands that the shell parser can't trace. On a connection like hers, auto mode has the classifier review both kinds instead, apart from unsandboxed retries. That treatment can also apply in plan mode while the classifier reviews commands, so she may not be asked about them at this stage.

**Stage 2: edit.** Priya wants to iterate while reviewing the changes, so she presses Shift+Tab to move to `acceptEdits`. Reads, file edits, and common filesystem commands, including `mkdir`, `touch`, `mv`, and `cp`, now run without asking.

**Stage 3: meet the boundary.** An `Edit` call aimed at a file outside her working directories is refused. The write block rejects `Write`, `Edit`, and `NotebookEdit` calls there, apart from some of Claude Code's own files. It places no limit on shell commands, MCP tools, or programs that hooks run. Because she also wants to confine where shell commands write, Priya turns on sandboxing.